**Q: I'm reviewing a state config from the fraud-detection skill's Medicaid policy crawl and one document has `null` for its `url`. I believe that's allowed rather than a bug. Correct?**

Correct. `state-policy/CRAWL.md`, in the fraud-detection skill of Anthropic's healthcare plugin (anthropics/healthcare), tells Claude to fill each document's `url` in `<state>.json` with the actual PDF href when it found one, and to leave `null` if the PDF needs a deeper click to reach. The neighboring field to check is `fetchVia`, which records how the state's site can be fetched. Its value is `"browser"` if curl gets a 403 error from the site and `"curl"` otherwise. The same instructions note that curl often gets 403s on state sites.